**My Claude Code mod's `/countdown 3` shows a "Time is up" toast after three one-second ticks. How do I prove that it isn't early and fires only once?**

Use a mock clock, collect the toasts in a stub, and check at two points in time:

```typescript
import { expect, mock, test } from 'claude-code/testing'

test('the countdown ends with a toast', async ($, on) => {
  const clock = mock.clock(on)
  const toasts: string[] = []
  on('ui.toast', ($, e) => {
    toasts.push(e.text)
    return { value: undefined }
  })

  await $.command.run({ command: 'countdown', args: '3' })
  await clock.advance(2000)
  expect(toasts).toEqual([])
  await clock.advance(1000)
  expect(toasts).toEqual(['Time is up'])
})
```

The empty array after two seconds shows that the toast doesn't come early. The single entry after the third second shows that it comes once. Each `advance` resolves after the due timers have run, so the test covers three seconds of behavior without waiting for them. Register the stub before the first call on `$`, because calling `on` later throws an error.